**Q: I'm new to all this, and logging in to command-line tools always trips me up. If I install the Vercel plugin in Claude Code, I'll still have to sign in to Vercel's terminal tool and connect my project by hand, right?**

No, the plugin is designed to take care of both steps. Its listing in the Claude plugin marketplace states that the plugin "handles Vercel CLI authentication and project linking automatically." The Vercel CLI is the terminal tool you are describing, authentication is the sign-in step, and project linking is the connection between your project and Vercel. The plugin also provides a `/vercel-setup` command, which initializes the Vercel CLI and links your project when you run it in Claude Code.